Syracuse University applied Claude-powered search to its institutional data to answer questions about donors. According to Anthropic's case study, the turnaround for a donor query fell from two weeks to minutes, a result the case study also describes as instant. The change gave the university's advancement staff immediate access to reports that were filtered and personalized.